**Managed Agents tool events as message parts**

Each tool use or tool result event in Claude Managed Agents becomes one OpenTelemetry GenAI conventions message part on spans:

| Managed Agents event | Message part |
| --- | --- |
| `agent.tool_use`, `agent.custom_tool_use` | `tool_call` |
| `agent.mcp_tool_use` | `tool_call` with `anthropic_mcp_server_name` |
| `user.tool_result`, `user.custom_tool_result`, `agent.tool_result`, `agent.mcp_tool_result` | `tool_call_response` |

Three event types produce calls, and four produce responses. Only the MCP tool use event adds a server name field.